Before recommending an add-on for Claude to her students, a finance lecturer wants the exact inventory of what it exposes. Her course covers fund holdings, screening and analyst research, and she needs to see whether those topics appear.

The Morningstar connector, listed in the Claude marketplace under the tagline "Up-to-date investment and market insights," provides six tools:

- `morningstar-id-lookup-tool`
- `morningstar-data-tool`
- `morningstar-analyst-research-tool`
- `morningstar-articles-tool`
- `morningstar-screener-tool`
- `morningstar-fund-holdings-tool`

Three of the names line up with her syllabus: `morningstar-fund-holdings-tool`, `morningstar-screener-tool` and `morningstar-analyst-research-tool`. The other three are named for ID lookup, data and articles. She copies all six identifiers into her handout as written. Each one begins with `morningstar-` and ends with `-tool`.